When clinic work calls for a roadmap of statutes, case law and search terms, the legal-clinic plugin in Anthropic's Claude for Legal supplies it through `/legal-clinic:research-start`. An analysis memo on an IRAC scaffold (the issue, rule, application and conclusion structure), with gaps in the research flagged, comes from `/legal-clinic:memo`. A first draft of a common clinic document is produced by `/legal-clinic:draft`. A lawyer still reviews and verifies what these commands return.